# Design note: a bug-fixing workflow in Claude Code built from several MCP servers

## Goal

Our team logs production errors in Sentry, tracks work in Jira and communicates in Slack. We want Claude Code to reach all three while it works on a fix.

## Approach

The Model Context Protocol (MCP) lets Claude Code connect to external services through MCP servers. Every server can supply tools, prompts and resources that extend what Claude can do. Claude Code can work with multiple servers in combination, so we will connect one for each service and treat the set as a single workflow.

## Servers and their roles

- **`mcp-atlassian`** gives Claude access to Jira and Confluence. In this workflow it serves to read the requirements on a ticket.
- **`sentry-mcp`** lets Claude automatically discover and fix bugs that are logged in Sentry. We will use it to fetch the details of production errors.
- **`slack-mcp`** allows Claude to post messages or to reply to specific threads. Its job here is notifying the team when work is complete.

## Intended flow

1. Claude reads the ticket requirements from Jira.
2. It pulls the related production error details from Sentry.
3. It works on the fix in Claude Code.
4. It tells the team in Slack that the work is done, either with a new message or with a reply in the thread where the bug was raised.

## Room to extend

The design isn't limited to existing servers. Custom MCP servers for our own tools and processes can join the same combination, alongside the Sentry, Jira and Slack servers.